Switching a workload from Claude Sonnet 5.5 to Claude Opus 5.5 while leaving settings at their defaults changes more than the model: the request moves from `high` to `medium` effort. Moving on from Claude Opus 5.5 to Claude Fable 5.2 on the Messages API brings it back to `high`. The cause is that the default for effort, the per-request Claude Platform setting that exchanges cost for intelligence, is specific to each model.